**Minimum PHP SDK version for files and skills on Foundry**

Developers who want to work with files or skills through Foundry from PHP need version 1.5.0 or later of the Anthropic PHP SDK. Both were added to the SDK's Foundry client on 2026-11-04, in the release that also introduced exception classes for HTTP statuses and API error codes.